Who records the address of the mirror that Claude Science installs packages from depends on the plan. For Team and Enterprise, it's an Owner, who finds **Code execution** in **Organization settings > Capabilities** and selects **Add** beside **Organization package mirrors**. Pro, Max, and Ultra users enter it themselves in the Claude desktop app: under **Your computer** on the **Science** sidebar page is the **Package mirror** field. When **Science** is missing from the sidebar, check **Settings > Capabilities** instead.